**Q: One of our dependencies is under the Elastic License. The code is available to read, so the claude-for-legal `oss-review` skill will count it as open source, right?**

It will not. The `oss-review` skill in Anthropic's `ip-legal` plugin tells Claude to flag non-OSI source-available licenses, and it states plainly that "these are not open source." The Elastic License is one of five that the skill names, along with SSPL, BUSL, Commons Clause and fair-source. Non-OSI is a category of its own in the skill's classification, separate from permissive, weak copyleft, strong copyleft, public domain and unknown. Catching non-OSI packages that pose as open source is one of the jobs the skill lists for itself.